**Logs or traces: two views of Claude API refusals**

A Go team wants to know why some of its Claude API requests are declined and which model was involved. One route is traces, since with API tracing the span for a request includes both the serving model and the refusal category. The other is its own logs, writing down `model` and the category on every refusal to reveal the prompts and models responsible. In Go, as in C#, that field is `StopDetails.Category`. Java and PHP use `stopDetails.category`, and the base name is `stop_details.category`.